A legal operations lead notices that flagged agreements sit unread because nobody knows whose desk they belong on, and reviewers have to reread each one from scratch. The `/triage-nda` skill in the Legal plugin of Anthropic's knowledge-work-plugins repository addresses both problems for non-disclosure agreements (NDAs) classified YELLOW (counsel review) or RED (full legal review).

For these two classifications, the skill tells Claude to identify the specific person or role that should review, provided the organization has defined routing rules. Claude is also to include a brief summary of the issues so that the reviewer can quickly understand the key points.

One more instruction applies to RED NDAs only. If the organization has a standard form NDA, Claude is to recommend sending it to the other side as a counterproposal.